**Decision guide: does the Claude Platform prefix check require work from you?**

The prefix check applies when thinking blocks are sent back to a model with preserved thinking. It tests whether `system`, `tools`, and earlier messages still match what came before each block. Work through these questions to see whether your integration needs changes.

**Which model do you call?** Preserved thinking covers `claude-haiku-5-5`, `claude-sonnet-5-5`, `claude-sonnet-5-6`, `claude-opus-5-5`, `claude-opus-5-6`, `claude-fable-5-1`, `claude-fable-5-2`, `claude-mythos-5-1`, and `claude-mythos-5-2`. If you call no model with preserved thinking, you are finished.

**Where do you call it?** The feature is stable on the Claude API, Amazon Bedrock (bedrock-runtime included), Claude Platform on AWS, Microsoft Foundry, and both variants of Claude Models on Google Cloud, Anthropic managed and Google managed.

**Who owns the conversation history?** No change is needed when claude.ai, Claude Code, or Claude Managed Agents keeps it. The Claude Agent SDK also qualifies, on the condition that the system prompt you hand to the SDK stays the same.

**Is your own code append-only?** Such code returns assistant turns untouched, reuses one copy of `system` and `tools` per conversation, and places updates in new final messages that stay put. It needs no change, provided nothing rewrites its requests in transit. If a library, proxy, or gateway sits between you and the API, compare its outgoing request with the one your code built.

**Do you use the MCP connector?** In that case append-only code carries one more obligation, which is to pin the tool list of each MCP server.